A team with services in several languages wants each one to reach Claude in Amazon Bedrock (`bedrock-mantle`) through the Anthropic client SDK. Every service needs a Bedrock-specific dependency. The Go service fetches it with `go get github.com/anthropics/anthropic-sdk-go/v2/bedrock`. The C# service adds it with `dotnet add package Anthropic.Bedrock`. For the TypeScript service the command is `npm install @anthropic-ai/bedrock-sdk`, and the Python service runs `pip install -U "anthropic[bedrock]"`, with `bedrock` in square brackets after the package name.